`alg` and `kid` are the two header values used in manual signature verification of a Sign in with Claude (beta) ID token. `alg` names the signing algorithm, and `kid` names the signing key. The procedure:

1. Fetch the keys from the `jwks_uri` listed in the discovery document.
2. Check `alg` against the app's **ID token signing algorithm** in the Claude Console.
3. Select the key whose `kid` and `alg` both match the header.
4. Verify the signature with that key, using a cryptography library for your language.

Keys rotate, so fetch again if none matches, and reject the token if there is still no match.